**The incident lifecycle in the On-Call Kit's policy file**

Anthropic's On-Call Kit, a reference implementation that is not maintained, keeps a team's standing on-call policy in a file called `ONCALL.md`. A team copies it from `templates/ONCALL.md` to the repo root and completes the `{{...}}` placeholders in oncall-setup Phase 2, the Interview. Mined suggestions can sit in the file as comments, yet every value is set by a person, and edits arrive by PR.

The file's scope is narrow. Severity levels, incident command and stakeholder communications belong to whatever incident-management process the team already has, which the kit plugs into without replacing. Claude does not run incidents under this policy, and its communication with stakeholders stops at the on-call channel.

Within that scope the file names four states in two pairs. The open pair is `active` and `stale`. The closed pair is `mitigated`, meaning that the fix is in and still being watched, and `resolved`, meaning done; the two are not to be merged. `stale` is a nobody's-watching alarm for an incident that looks abandoned, whether it was fixed and never closed or was genuinely dropped. It is not a closure.

Evidence standards differ by direction: "Promotions climb a ladder; demotions don't." To suggest that a stale or closed incident is live again, Claude needs evidence newer than the verdict it would overturn, and neither its own earlier posts nor another look at an unchanged status line qualifies as activity. Treating an incident as quieter may rest on older evidence. The asymmetry follows from cost: a mistaken "quieter" is cheap to fix, whereas a mistaken resurrection is the failure that the ladder was built to prevent.